`$client->request()` in the Anthropic PHP SDK makes a request to an undocumented endpoint while keeping authentication, retries and the client's other features. Its named arguments describe the call: `method` for the HTTP method, `path` for the endpoint, and `query`, `headers` and `body` as arrays of values to send.

```php
$client = new Client();

$response = $client->request(
    method: 'post',
    path: '/undocumented/endpoint',
    query: ['dog' => 'woof'],
    headers: ['useful-header' => 'interesting-value'],
    body: ['hello' => 'world']
);
```